**Q: I'm a junior developer. Would CodeRabbit's reviews teach me anything, or do they just flag mistakes?**

Anthropic's case study on CodeRabbit says they are meant to teach. It describes the Claude-powered code review platform as providing senior developer-level insights that bridge knowledge gaps between junior and senior developers and make code reviews more educational and accessible. Aravind Putrevu, Developer Relations Lead at CodeRabbit, made the same point about Claude without naming a model version. "Claude empowers developers by delivering insights into architectural patterns and code dependencies," he said. "Its contextual explanations accelerate developer learning while proactively identifying security vulnerabilities." Both statements are claims from the case study and from CodeRabbit.